**Onboarding conversation: running unattended work on Claude Managed Agents**

*New engineer:* I need an agent session to start every Monday and call a vendor's command-line tool. Do I set up a cron host?

*Mentor:* You can skip that. Claude Managed Agents added scheduled deployments on June 9, 2026. They ran sessions on a cron schedule, so teams no longer had to manage a scheduler of their own.

*New engineer:* The vendor CLI reads its key from an environment variable. Where does the key go?

*Mentor:* In a vault, where Managed Agents keeps credentials. That same day, vaults gained environment variable credentials, which securely injected secrets into the agent's sandbox. They were meant for CLIs, SDKs and other services that authenticate through environment variables.

*New engineer:* The job uses several agents. When a webhook fires, how do I tell which thread it came from?

*Mentor:* Read `session_thread_id`. From June 9, the `session.thread_*` webhook events included that field to identify the multiagent thread behind the event.

*New engineer:* We use Claude Platform on AWS with a self-hosted sandbox. Can I see what is queued for it?

*Mentor:* Yes. `GET /v1/environments/{id}/work` lists pending work for a self-hosted sandbox, and it reached Claude Platform on AWS on June 10, 2026. The IAM action that authorizes it is `GetEnvironment`. Don't confuse it with `ListComplianceActivities`, which authorizes a different endpoint that arrived there a day earlier: the Compliance API Activity Feed at `GET /v1/compliance/activities`.